Claude Models on Google Cloud comes in an Anthropic managed form and a Google managed form, and both name Claude Opus 5.6 `claude-opus-5-6`. The Google managed form has an endpoint limit: its regional endpoints don't serve Claude Opus 5.6. Code migrating there from Claude Opus 4.6, Claude Opus 4.5 or Claude Opus 4.1 has to send its requests to a global endpoint or a multi-region endpoint.